**Q: I administer Claude Code for our engineers. If I block inline shell commands in skills centrally, can someone just flip it back in their own config?**

No. The key in question, `disableSkillShellExecution`, stops `` !`...` `` and ` ```! ` inline shell commands in skills and custom commands. It can go in any settings file (user, project, local, or managed), but a `true` in managed settings can't be overridden by `false` elsewhere. Deploy this through the managed settings your organization controls:

```json
{
  "disableSkillShellExecution": true
}
```

An engineer who then writes `false` in `~/.claude/settings.json`, `.claude/settings.json`, or `.claude/settings.local.json` does not get inline shell back. Bundled skills and skills that you deploy through managed settings are unaffected by the block.